`/compact` and `/clear` are the two Claude Code commands for a full context window, meaning the model has reached the maximum amount of text it can consider at once. This condition is different from hitting a usage limit. `/compact` summarizes the history to free up context so that work can continue. `/clear` starts a fresh conversation while project memory stays, and it fits when the older history is no longer needed. `/clear` cannot be undone.